**Self-test: typing, display and model switching in Claude Code 2.1.301**

Each question concerns Claude Code 2.1.301, released October 15, 2026.

**Q1. In vim mode, which key jumps to the matching bracket, and what can it combine with?**
The `%` motion, which this release added. It works alone as a jump, and it works together with d, c or y.

**Q2. A mod (an extension with its own hooks and drawn interface elements) shows an `Input` with `rows` in the terminal. What does Enter do?**
It submits. The `rows` addition gave mods a text field of several lines, and there are two ways to begin another line in it: Shift+Enter, or a backslash typed before Enter.

**Q3. Which four LaTeX delimiters render in Claude's responses, and on which surface?**
The surface is VS Code. The block forms are `$$` and multi-line `\[ … \]`; the inline forms are `$…$` and `\(…\)`.

**Q4. You switch to a model whose context window is smaller than your conversation. Which model writes the summary?**
The previous one. The release improved the switch so that a conversation too long for the new model is first summarized by the model that was in use.

**Q5. True or false: `%` in vim mode is only a cursor movement.**
False. It can also serve as the motion for the d, c and y operators.